The toggle labeled **Compliance API** lets an organization admin disable the Compliance API, in a standalone Claude Console organization (no parent organization) that doesn't have Enterprise Frontier Safeguards. Turning it off deletes none of the events already recorded, and turning it back on resumes recording. The risk lies in the interval between: activity that isn't recorded while the Compliance API is off can't be recovered later.